**I pushed `forceLoginOrgUUID` to every laptop, so Claude Code should now demand our org login. Yet a colleague who logged out still started a session. What did I miss?**

That key does less than you expected. The Claude Code managed setting `forceLoginOrgUUID` makes the computer follow your Enterprise Admin Console and refuse other organizations. On its own, it does not require anyone to sign in. A developer who ran `claude auth logout`, or who never signed in, can still start a session on a cloud provider. The key that makes such sessions depend on the organization sign-in is `enforceAnthropicSignIn`, but don't set that one on computers that also run Claude Desktop on your provider.